**Questions about OAuth sign-in for tunneled MCP servers in Claude Enterprise**

*When do the ordinary connector steps in claude.ai need a check first?*

They need one when the MCP server's OAuth authorization server is inside your network, or when that server's source-IP allowlist blocks Anthropic. In either situation, what you do depends on whether the MCP tunnel has a route (a named path through the tunnel's proxy) to the authorization server and whether split metadata is published.

*Our authorization server is internal and we routed only the MCP server. What now?*

With no route for the authorization server, set up OAuth sign-in through the tunnel. That procedure takes the place of the ordinary steps for adding a custom connector.

*We have the route but haven't published split metadata.*

Set the Tunnel OAuth configuration. This also replaces the ordinary steps, in which **Tunnel OAuth configuration** stays off.

*We have both the route and split metadata. Could sign-in still fail?*

It can, if the MCP server's `/.well-known/oauth-protected-resource` document omits the route's hostname from `authorization_servers`. Check it for the server you are adding. When the hostname is present, continue with the ordinary steps. When it is absent, edit the document.

*The `tunnel-client` log shows `relay authenticated`. Does that settle it?*

No. That line means only that Anthropic accepted the tunnel's connect token. Whether the domain and certificate are right is established by one test alone, a tool call made through the tunnel to the connector, whose URL has a form like `https://docs.abc123.tunnel.anthropic.com/mcp`.